Confirming that a specific user still has a sign-in connection, the lasting link created by signing in with Claude (beta), can't be done by name, since its Console row omits the user. It is done by ID and needs the Admin role. Open the app from the Claude Console's OAuth apps page at `https://platform.claude.com/customers/oauth-apps`, and note the **Connection ID** shown for the user on **User events**. Then switch to **Overview** and look for a match in the list of all active connections, the **Linked customers** section.